**Q: Quick checklist before I launch a round's full eval pass?**

Three gates, when hill-climbing a Claude-powered app on a fixed eval:

1. **Premise-probe config levers.** If the change is a model parameter, tool config, `effort` or similar, run one case and confirm it is accepted.
2. **Print the resolved scope.** Compare case count × reps × model × estimated cost with the approved plan.
3. **Canary.** Ahead of an unattended or expensive pass, run one case and compare its error and latency profile with the baseline's.

The arithmetic favors doing them: each gate costs at most one case, while the full pass costs all of them.